A research team's GitHub Actions workflows need a workspace and deploy rights, with no secret stored in the repository. The Anthropic Terraform provider on the Claude API builds this from five resources, applied after `ant auth login --profile admin --scope org:admin`.

```hcl
resource "anthropic_workspace" "research" {
  name = "research"
}

resource "anthropic_service_account" "ci" {
  name = "research-ci"

  lifecycle {
    create_before_destroy = true
  }
}

resource "anthropic_workspace_service_account" "ci" {
  workspace_id       = anthropic_workspace.research.id
  service_account_id = anthropic_service_account.ci.id
  workspace_role     = "workspace_developer"
}

resource "anthropic_federation_issuer" "github" {
  name       = "github-actions"
  issuer_url = "https://token.actions.githubusercontent.com"
}
```

The membership resource gives the service account the developer role in the workspace. The issuer represents GitHub, and its signing keys come from OIDC discovery. The fifth resource, `anthropic_federation_rule`, points at the issuer, targets the account and states which runs qualify.

This is Workload Identity Federation: a matching run exchanges its OIDC token for a short-lived access token that acts as the service account in the workspace.